The dashboard stays empty. A developer of a garden supply marketplace sends two hundred seed catalogs to Claude in one Python call, and his next line of code tries to display the extracted plant lists straight away.

His call is `client.messages.batches.create(requests=[...])`, which belongs to the Message Batches API, the Claude Platform way to process many PDFs in one request. Batches are processed asynchronously: creating one submits the work, and the results are retrieved once processing ends.

The fix is to split his code into stages. The first stage creates the batch of PDF requests. A second stage checks the batch's progress. When processing has ended, a third stage retrieves the results and fills the dashboard. Until then, the page can tell sellers that their catalogs are still being read.